**Q: The eval liked my new rule and Claude said to keep it. What's the last step, and does it affect the review comments we get on GitHub?**

Merge `REVIEW.md` into your default branch. That is what makes the `/code-review` command in Claude Code follow the rule you tested with `/eval-builder`.

It can affect GitHub comments as well. The managed Code Review service, which comments on your pull requests on GitHub, reads the same file, so its reviews can change after the merge. The eval's scores describe only the `/code-review` command. The Code Review service runs its own review, so its results can differ from what you measured.

`/eval-builder` is in public beta and requires a Claude subscription and Claude Code v2.1.346 or later.